The bucket and key for Enterprise Frontier Safeguards (EFS, in beta) on Claude requests sent through a software vendor are held by the company, and the vendor helps set them up. After accepting the terms, the company asks the vendor how to do that. The vendor connects the bucket and key and turns on EFS in its product, which it must support. For these requests, the company should not add cloud resources in the Claude Console.